**Does the old access token stay valid until its expiry after I refresh?**

*We use the TypeScript SDK in a sandbox, and I planned to let the previous token run out naturally.*

Don't count on it. Within a few minutes of a refresh in Linked billing (Claude Platform OAuth, beta), a Claude API request made with the customer's earlier OAuth access token gets a `401`. A client can respond by reading the sandbox's credentials file again and sending the request with the new token.

Your SDK is one of two exceptions. With the TypeScript or C# SDK on its own, that one request fails instead. Send it once more from your code, because the next request uses the new token.